**My plan was to create a thread in a Claude Managed Agents session and post events to it, like in a chat app. Neither call seems to exist. What am I getting wrong?**

Events go in at the session level. Use `client.beta.sessions.events.send` in Python or TypeScript, or `client.Beta.Sessions.Events.Send` in Go. The thread-level events resource, `sessions.threads.events`, is for reading and has just `list` and `stream` (Go: `List` and `StreamEvents`).

Threads also can't be created through the SDK. `client.beta.sessions.threads` has no `create`, `update` or `delete`, and its methods are `list`, `retrieve` and `archive`. So restructure the code: send through the session, find its threads with `sessions.threads.list`, and follow a particular thread with `sessions.threads.events.stream`.